**Several of us manage the Claude Desktop config, and a pipeline writes to it too. How do I keep my API write from overwriting someone else's edit?**

Include `expected_version` in the body of your write to the Admin API's `desktop_config` endpoint. Set it to the `version` value from your read, or to `0` when nothing has been saved yet. If anyone changed the configuration after you read it, the write fails with `409`. In that case, read the configuration again, reapply your change, and send it with the new version number. Leaving the field out removes this protection and the last writer wins. Because every write replaces the whole document, that can wipe out a colleague's edit to settings you never meant to touch.